Growing a Claude Team or Enterprise organization does not have to start with an admin every time. A regular member can go to the account selector in Claude and submit a colleague's email address, subject to the same domain restriction as other join methods: it has to belong to an allowed domain. The colleague comes in with the default member role on the lowest available seat tier. Where enabled, this route is known as member-to-member invites.